List Workspace Members and Create Workspace Member are two Claude API endpoints that share one path, the `members` collection under a workspace. The HTTP method separates them: List Workspace Members uses `GET` to list the members of the workspace given by `{workspace_id}`, and Create Workspace Member uses `POST` to add a member to it.

```
GET  /v1/organizations/workspaces/{workspace_id}/members
POST /v1/organizations/workspaces/{workspace_id}/members
```